Linked billing, part of the Claude Platform OAuth beta, lets your app bill requests to a customer's Claude organization, but three features can't bill a customer: Message Batches, Claude Managed Agents, and billable code execution. Once you move a customer off their own API key and onto Linked billing, you pay for those three yourself. If Anthropic has limited your organization to billing customers, it can't use these features at all.